The volunteer who maintains a community choir's website runs rehearsals through Zoom's full-page meeting screen, and he would like to log who joins, who leaves and who is stuck waiting to be let in. That full-page screen is Client View in the Zoom Meeting SDK for Web, and it is driven by the `ZoomMtg` object. According to the Zoom plugin's web reference in Anthropic's knowledge-work-plugins repository, Client View listens through `ZoomMtg.inMeetingServiceListener`, which takes an event name and a callback that receives `data`:

```javascript
ZoomMtg.inMeetingServiceListener('onUserJoin', (data) => {
  console.log('User joined:', data);
});

ZoomMtg.inMeetingServiceListener('onUserLeave', (data) => {
  console.log('User left:', data);
});

ZoomMtg.inMeetingServiceListener('onUserIsInWaitingRoom', (data) => {
  console.log('User in waiting room:', data);
});

ZoomMtg.inMeetingServiceListener('onMeetingStatus', (data) => {
  console.log('Meeting status:', data);
});
```

`onUserIsInWaitingRoom` covers the waiting room, and `onMeetingStatus` reports changes in the meeting's status.